**We run a lot of Managed Agents sessions. Is there an overview for finding a particular one and seeing what it cost?**

The session viewer in the Console has that list (sidebar, **Managed Agents**, then **Sessions**; open to Developers and Admins only). For each Claude Managed Agents session it displays the ID, name, status, agent, tokens in and out, and cost.

To narrow things down, filter by status or by created time. If you already have a session ID from your logs, search for it directly. The viewer also includes a timeline minimap, and in multiagent sessions that minimap gives each thread its own lane.